# Test plan: proving that a harness's history edits are caught

**Scope.** These tests target a Claude API client that replays `thinking` blocks. The prefix check verifies that the conversation before a replayed block is unchanged, and `prefix_mismatch_behavior` selects the response to a failure. Every test sends the preserved-thinking beta header.

**Test 1: clean upgrade.** Record two turns on Claude Opus 5 and replay them to Claude Fable 5.1. Expect `input_transformations` to equal `[]`, with the old thinking kept, passed to the model and included in input tokens. The client needs no special handling.

**Test 2: edit ahead of an inherited block.** Change the first user message, then replay. The Claude Opus 5 blocks stay valid, because they hold no conversation record that Claude Fable 5.1 could compare. A fixture built only from older-model thinking therefore proves nothing about edits, and the fixture must contain a turn that Claude Fable 5.1 produced.

**Test 3: edit ahead of a native block.** Run it on Claude Fable 5.1, Claude Opus 5.5 and Claude Sonnet 5.5, each with its own thinking. The last two showed the same results as Claude Fable 5.1 on 2026-09-23 and 2026-09-29 respectively:

| `prefix_mismatch_behavior` | Expected result |
|---|---|
| `"error"` | 400 |
| `"drop_block"` | `prefix_binding_mismatch` drop |
| unset | `thinking_mismatch_allowed` entry |

**Test 4: Claude Sonnet 5.5 with `"between_tools"`.** This thinking type replaces `"disabled"` on that model. Assert a 400 when `block_binding` is sent with it, so `drop_block` cannot be tested in this mode. Then send an edited history without `block_binding`; when the request returns no error, the failed blocks are listed as `thinking_mismatch_allowed`. The harness passes when it only appends, or strips thinking blocks from the edited turn onward.